An engineer maintains a factory-maintenance agent that reaches an in-cluster MCP server. He installed with `tunnel.id: ""`, and the connection was created for him. An upgrade is due, and he fears the blank field will produce a duplicate, so he has drafted a script that looks up the ID and pastes it into `values.yaml`.

Duplicates are not a concern with the Anthropic Helm chart for MCP tunnels, in research preview on Claude Platform. Under programmatic access, the chart's setup component creates the tunnel at install when `tunnel.id` is empty, then records its ID in the `mcp-tunnel` Kubernetes Secret. When the component runs again, during an upgrade or a tunnel token rotation, it reuses that stored ID and never creates a second tunnel.

He can drop the script. To rotate the token, he increments `tunnel.tokenVersion`, which takes effect on the next upgrade. He should always pass `--version` to `helm upgrade`.